A department's IT administrator gets a ticket: a researcher can't link a lab server to Claude, and the server sits behind a firewall that blocks most outgoing traffic. The administrator needs to know which addresses to open.

For a machine connected to Claude Science (beta, paid Claude plans) as your own compute, the firewall should allow outbound HTTPS to these four hosts:

```
api.anthropic.com
platform.claude.com
claude.ai
downloads.claude.ai
```

Installing packages takes additional hosts: `pypi.org`, `files.pythonhosted.org`, `conda.anaconda.org`, `cran.r-project.org`, `github.com`, and `*.githubusercontent.com`.

When the firewall can't allow these sites, the researcher should connect the server over SSH instead.